**Ten tags spanning quizzes, learning, and work**

Ten category tags label a single plugin in the Claude marketplace. Quiz Maker, Interactive Quiz, and Trivia concern quizzes. Education, Formative Assessment, Study Tools, and Test Prep concern teaching and study, while Employee Training and Team Meeting concern the workplace. Engagement completes the set. The listing that carries all ten tags is the one for the Kahoot! plugin.